# Team Conventions: Owning the Shared Prefix of a Claude API Tutor

Our tutoring service runs thousands of independent Claude API conversations on one `system` prompt and one `tools` list. These conventions govern changes to them.

**1. The shared prefix has an explicit breakpoint.** Automatic prompt caching amortizes within one conversation only, and alone it can be a pure surcharge. Explicit `cache_control` breakpoints suit a static prefix shared across conversations, and prefix layers that change at different rates. In the worked example of Anthropic's cookbook, one breakpoint on the static system prefix roughly halved cost per task across independent tasks.

**2. A session's `system` and `tools` never change, and `messages` only grows.** On models that run the preserved-thinking check, each thinking block (earlier reasoning) is bound to its conversation. An edit that restarts the cache also invalidates those blocks.

**3. Prompt releases are versioned per conversation.** A lesson in progress keeps receiving the exact bytes stored at its start, and new lessons get the new bytes. Trimming or relocating text is an edit too. Without versioning, running lessons take one cold miss and, where the check is enforced, are rejected until their thinking blocks are dropped.

**4. Passing the check does not mean keeping the cache.** The check ignores `cache_control` markers, `effort`, `max_tokens` and `tool_choice`. Reviewers still treat a change to `thinking` or top-level `effort` between requests as a cache restart.

**5. Effort changes are classified before merge.**

| Change | Cache result |
|---|---|
| Default sent explicitly | Same as omitting it |
| Top-level value changed between requests | Treat as restarted |
| Per-message change, accepted by model and `thinking` setting | Kept |
| Per-message change, not accepted | Request returns a 400 |